Which confusion test governs a trademark question depends on the jurisdiction. A UK matter falls under TMA 1994 §5(2), which keeps the EU's global appreciation approach after Brexit while its case law diverges, making a check for UK-specific decisions necessary. An EU matter is assessed by global appreciation under Art. 8(1)(b) EUTMR, and a US federal circuit applies a multi-factor test (*Sleekcraft*, *Polaroid* or *du Pont*, for example). This three-way mapping is how the `/ip-legal:clearance` skill in Anthropic's claude-for-legal repository describes the frameworks.